**Q: What should my retry logic do after `schema_enforcement_failed`? Same request again, or is that pointless?**

Resending is worth a try. That stop reason comes from Claude Opus 5.6 and Claude Sonnet 5.6 when structured output never matches your JSON schema, and sending the same Claude API request again can succeed. The SDKs won't retry it for you. Discard the failed response first, and if you were on a message thread, send the request as a new thread.

Keep one side effect in mind: server tools, such as web search, can run again on the new attempt.

A second failure calls for inspection. Compare the prompt with the schema and confirm that they ask for the same keys and values. A prompt asking for `priority` while the schema defines `urgency` is the kind of mismatch to look for.